Tomas loads property listings into a database using an agent that returns data matching a schema. His job checks that each run succeeded and then saves the output. A few rows turn out empty, even though every run was reported as successful.

In the Agent SDK, a result message can end with `subtype: "success"` while `structured_output`, the field for validated output, is `None` in Python or `undefined` in TypeScript. The run completed, but no validated output exists. Checking the subtype alone therefore isn't enough, and application code should treat this result as a failure.

In Python, with `result` holding the result message:

```python
if result.subtype == "success" and result.structured_output is None:
    raise RuntimeError("Run finished without validated output")
```

Tomas then checks for two causes: a request that Claude declined, and a schema that no output can satisfy.